If a harness regularly rewrites already-sent turns of a Claude conversation to mask content, it keeps editing history that replayed thinking blocks rely on. Text masked before Claude first receives it needs no later change, and the history stays as sent. For harnesses that redact routinely, the fix is to redact before the first send.